Omar, a contractor helping a travel agency, discovers that its Anthropic Workspace was set up with the wrong profile attached. He asks how to correct a value that Terraform will not let him edit.

In the Anthropic Terraform provider, two arguments of `anthropic_workspace` cannot be changed once set: `user_profile_id`, the attached user profile, and `external_key_id`, the customer-managed encryption key configuration. To use a different value, Omar creates a new workspace as another `anthropic_workspace` resource and moves over to it.

A passing plan is not proof that an edit will work. A value not known until apply, such as the `id` of a resource that the same plan creates, passes the plan. If it turns out to be different, the apply fails and the workspace stays as it is.

The new workspace and its key must have the same user profile, or both must have none.